A class that handles raw video frames under version 2.4.12 of the Zoom Video SDK for Linux needs a cursor callback even when it does nothing with cursor data. According to the Zoom plugin's Linux guide in anthropics/knowledge-work-plugins, that callback may be left as `{}`:

```cpp
virtual void onShareCursorDataReceived(ZoomVideoSDKShareCursorData info) override {}
```

It sits beside two others, `onRawDataFrameReceived(YUVRawDataI420* data)` and `onRawDataStatusChanged(RawDataStatus status)`. All three belong to `IZoomVideoSDKRawDataPipeDelegate`, whose set of methods can grow or shrink from one SDK version to another, as the guide warns.